Citations in an asset-comps analysis are added at the moment information is extracted, and filling them in after the draft is written counts as a mistake. Other errors Claude is told to avoid include relying on Wikipedia, discussion boards or unreliable sources, the phrase "Studies show..." with no studies cited, a trial phase with no registry link, and an approval year with no link to the FDA announcement or label. A correct form is `[Drug X's Phase 3 trial (NCT#####)](url) enrolled 200 patients`. The list appears in `asset-comps/references/04-writing-style.md` in Anthropic's anthropics/life-sciences repository.